**Improving a tool description on Bedrock Mantle or Vertex**

A developer running Claude on Bedrock Mantle or Vertex has better wording for a tool and several conversations in progress. Those conversations keep the old text, and the new wording starts with the next conversation. The only tool-change header there is `mid-conversation-tool-changes-2026-07-01`, which adds and removes tools by reference. Swapping a definition under an existing name takes a `tool_definition` with the `inline-tools-2026-09-15` beta, available on Microsoft Foundry, Claude Models on Google Cloud (Anthropic managed), Claude Platform on AWS and the Claude API.